**The Control subject token in Claude Tag's connection check**

The token for your **Control subject** is the one your gateway must accept, with a 2xx status, during the connection check in Claude Tag's **Connect a gateway** dialog under Federated agent access. If the gateway refuses it along with every other token, the check fails. Usually the gateway is missing the control subject, or one of its issuer, audience, or key settings is wrong, so those are the values to compare.